Windsor.ai for Search Ads is a plugin in the Claude marketplace that lets users report on and manage search ads from Claude. It covers three ad platforms: Google Ads, Microsoft Ads (Bing Ads) and Yahoo! JAPAN Ads. The plugin is made by Windsor.ai and is listed under the Marketing and APIs categories. Its developer tier is "Verified", a label for plugins that come from developers whose identity Anthropic has verified.